No service level agreement covers the reference code, no contributions are accepted, and Anthropic does not maintain it. Ownership of anything built from a fork rests with the company that forked the repository. These terms follow from the code's status as an open reference implementation rather than a supported product, and they apply to Anthropic's blueprint for commerce agents on Claude.